The Detail sheet in the cash-flow-snapshot workbook (a skill in Anthropic's small-business plugin) lists all transactions grouped by forecast window and sorted by date within each group. A running net column tracks cumulative inflows minus outflows within the window, and a subtotal row at the bottom of each window gives total inflows, total outflows and net. Past transactions are greyed out in a separate section at the bottom for reference. All three windows must have rows, so an empty one shows a "No transactions in this window" placeholder row.